**Choosing a Tool in the PlanetScale Connector for Claude**

The PlanetScale connector for Claude gives access to a user's PlanetScale organizations, databases, branches, schema, and Insights data. The kind of question being asked points to the tool that fits it.

**Does the task involve running a query?** The connector splits queries across two tools. Reading goes through `planetscale_execute_read_query`, and writing goes through `planetscale_execute_write_query`.

**Is the question about Insights data?** The tool for retrieving PlanetScale Insights data is `planetscale_get_insights`.

**Is the answer likely to be in documentation?** For that case the connector provides `planetscale_search_documentation`.

**Is the question about regions or cluster sizes?** Regions for an organization are listed by `planetscale_list_regions_for_organization`. Cluster size SKUs, meaning the cluster size options, are listed by `planetscale_list_cluster_size_skus`.

**Is the question about billing?** Two tools cover invoices at different levels of detail. `planetscale_list_invoices` lists the invoices, and `planetscale_get_invoice_line_items` retrieves the line items of an invoice.

| Need | Tool |
|---|---|
| Read query | `planetscale_execute_read_query` |
| Write query | `planetscale_execute_write_query` |
| Insights data | `planetscale_get_insights` |
| Documentation search | `planetscale_search_documentation` |
| Regions | `planetscale_list_regions_for_organization` |
| Cluster sizes | `planetscale_list_cluster_size_skus` |
| Invoices | `planetscale_list_invoices` |
| Invoice line items | `planetscale_get_invoice_line_items` |